The merger-model skill in Anthropic's anthropics/financial-services repository organizes its accretion/dilution work into seven steps. Step 1 gathers inputs, Step 2 analyzes the purchase price, and Step 3 lays out sources and uses of funds. Step 4 calculates pro forma earnings per share (EPS) and the resulting accretion or dilution. Step 5 runs sensitivity analysis, Step 6 finds breakeven synergies, and Step 7 produces the output.